"Preparing your security program for AI-accelerated offense," a post from Anthropic, contained two forecasts about AI and software security. The first was that models with capabilities similar to those of Claude Mythos Preview, Anthropic's newest frontier model at the time, would be widely available before long. The second was that within the next 24 months, AI models would find vast numbers of bugs that had sat unnoticed in code, possibly for years, and chain them into working exploits.